A craft brewery ran a summer tour, and its developer had Claude label each visitor comment in a fixed JSON shape. The season is over and the script is idle, so she wonders what is still held on the platform's side.

The feature she used is structured outputs on Claude Platform, in which Claude's response follows a JSON schema sent with the request. Its zero data retention (ZDR) eligibility is "qualified", and the terms are specific. The visitor comments in her prompts were not stored, and neither were Claude's labels. The JSON schema is the only thing cached, and it stays for up to 24 hours counted from its last use. One exception comes with these terms: restrictions apply to Covered Models, so she should check whether the model she called falls in that group.